Wrongly bringing an incident back to life is the mistake Anthropic's On-Call Kit guards against, whereas wrongly calling one quieter is considered cheap to fix. The evidence bar is therefore uneven. Older evidence can support a quieter reading, but a suggestion that a stale (abandoned-looking) or closed incident is live again must rest on something newer than the verdict being overturned. Posts Claude made earlier and a re-read of an unchanged status line are excluded as activity, or the sweep would preserve every zombie incident. ONCALL.md names the rule "Promotions climb a ladder; demotions don't."